`user_profile_not_billable` is the error that requests get when they are billed to a newly created Claude Platform organization that has no billing set up yet. In Linked billing, a Claude API beta, this can follow an approval by an account that belonged to no Claude Platform organization. The approval page offers such an account **Set up Claude Platform**, which opens the Claude Console to create an organization and then returns to the approval. The error continues until that organization has billing set up.